A workflow that pauses mid-run to wait for the human is forbidden by rule 3 of the Claude Code Migration Kit's CLAUDE.md, so the rule stress test exits once its findings are ready. Changing the rulebook is the human's act at the gate. Agents hand over evidenced amendment proposals and adherence findings, leave the translations out, and remove both translator workspaces, with the report confirming it. The translation fan-out stays blocked pending human sign-off. This is how Round 1 of `prompts/03-stress-test.md` closes.